**I keep mixing up enrollment URLs and action URLs for user profiles. Are they the same call in the Python SDK?**

They are two separate beta calls in the Anthropic Python SDK, with different endpoints and different return types.

The enrollment URL comes from a method directly on the profiles resource: `client.beta.user_profiles.create_enrollment_url(user_profile_id)`. It posts to /v1/user_profiles/{user_profile_id}/enrollment_url, takes just the profile ID, and returns a `BetaUserProfileEnrollmentURL`.

An action URL comes from a sub-resource: `client.beta.user_profiles.action_urls.create(user_profile_id, **params)`. That one posts to /v1/user_profiles/{user_profile_id}/action_urls, accepts further parameters, and returns a `BetaUserProfileActionURL`.

```python
enrollment = client.beta.user_profiles.create_enrollment_url(user_profile_id)
action = client.beta.user_profiles.action_urls.create(user_profile_id, **params)
```